# Design note: a computer use agent that spans Opus and Sonnet versions

**Goal.** One agent loop should run on Claude Opus 5.5, Claude Sonnet 5.5, Claude Opus 5.6 and Claude Sonnet 5.6. It operates a desktop through computer use, calls tools, and replays thinking blocks (the model's reasoning from earlier responses) on later turns.

**Computer use.** The loop standardizes on the `computer_toolset_20260801` toolset. Claude Opus 5.5 needs it, and Claude Sonnet 5.5 needs it on the Claude API and Google Cloud. Claude Opus 5.6 and Claude Sonnet 5.6 don't offer the earlier `computer_20251124` tool anywhere, Amazon Bedrock included.

**Tool selection.** The loop never forces a tool call, because forced `tool_choice` returns a 400 on Claude Opus 5.5 and Claude Sonnet 5.5.

**Thinking.** The loop leaves thinking on. Claude Opus 5.5 can't disable it and exposes only effort, which defaults to `medium`.

**Conversation state.** Thinking blocks on Claude Opus 5.5 and Claude Sonnet 5.5 are tied to the model and the conversation. The 5.6 models enforce the history-editing check, which catches edits to earlier turns, for every account. Their blocks don't carry to earlier models and work only in the producing account or one linked to it. The loop therefore keeps history append-only and pins each conversation to one model and one account.

**Advisor tool.** When Claude Sonnet 5.5 uses the advisor tool, it rejects Claude Opus 4.8, Claude Opus 4.7 and Claude Sonnet 5 as advisors. Configuration validation blocks those three.

**Excluded features.** The design does not rely on 300K batch output, which neither 5.6 model has. It treats fast mode as unavailable on both unless Anthropic's docs list it.